The API keys page in the Claude Console is where users view or create their own API keys. It serves a different need from the Admin API's Retrieve API Key endpoint, `GET /v1/organizations/api_keys/{api_key_id}`. That endpoint is intended for programmatic key management, requires an Admin API key, and looks up one key in the organization by ID without ever returning its secret value.